**Q: `claude_code_approvals_org_policy_updated`: is this the org-wide on/off switch for Claude Approvals?**

It isn't. In the Claude Compliance API, `claude_code_approvals_org_policy_updated` is scoped to a single GitHub organization. It records an admin changing the organization policy setting of Claude Approvals for that GitHub organization, meaning either whether its policy applies or which repository holds the policy. The switch you're thinking of, on or off for the whole Claude organization, is recorded as `claude_code_approvals_org_settings_updated`. To see the per-GitHub-organization policy changes:

```
GET /v1/compliance/activities?activity_types[]=claude_code_approvals_org_policy_updated
```